**Preventing a personal plugin's tool from passing as a managed server's**

A tool from a personally installed Claude Code plugin carries a name of the form `mcp__<plugin>__<tool>`, which could read as belonging to an MCP server that the organization delivers. Delivered servers are the `managedMcpServers` entries and the servers of the enterprise `managed-mcp.json`; the policy read lists the latter under `managedMcpServers` as well. If a `user`-tier plugin's tool name would read that way, the registration is refused, whether or not an `allowedMcpServers` allowlist exists. This check belongs to the sec-default mod's `tool.register` hook.